**Restart Claude** is a control in the Advanced section of a Claude project's **Project settings**. It restarts the project conversation, the single ongoing conversation where you hand Claude work and it starts a thread for each task. Use it when Claude has stopped responding in that conversation. Projects are in public beta on Pro, Max, Ultra, Team, and Enterprise plans.